**One session or several: deciding by token cost**

Routine work in Claude Code is more cost-effective in a single session. Research, review, and building new features are different, since there the added tokens of running several instances in parallel usually pay off. The cost rises significantly because every instance keeps a separate context window, and each additional active one increases consumption. The multi-instance setup in question is an agent team, which is experimental and turned on with `CLAUDE_CODE_EXPERIMENTAL_AGENT_TEAMS=1`.